A video-rendering company launches one sandbox per agent session from a shell script. The script has grown branches for machine selection and retries, and the team would prefer to move that logic into the service it already maintains in Go.

Self-hosted Claude Managed Agents (beta) supports claiming work from application code. The script approach relies on the `ant` CLI's `ant beta:worker poll --on-work`, and the alternative is the poller that three SDKs provide:

* Go: `environments.NewWorkPoller()`
* Python: `work.poller()`
* TypeScript: `new WorkPoller()`

The poller polls the environment's work queue and hands over each session that it claims. Launching the sandbox is left to the calling code, which is where the company's machine selection can live. Because that code sits between the claim and the worker that runs the session, it also forwards the work item's secret, the per-session credential, into the sandbox.